Which tabs are open, which one is active, and what has changed: a custom Python driver for Claude's beta browser toolset has to report this. Describe each tab by `tab_id`, `title`, `url`, and `active` in a `BetaBrowserStateTabEntryParam`, put the list in `BetaBrowserState(tabs=..., state_changes=...)`, and return it from a method named `_browser_state(self, context: BetaToolsetCallContext)`. Options meant for the toolset, such as `url_policy`, reach the base class through `__init__`:

```python
def __init__(self, backend, **options):
    super().__init__(**options)
    self.backend = backend
```